**Q:** Writing a support runbook for Claude Platform OAuth linked billing (beta). In what order should we work an `access_denied`?

**A:** The redirect URI receives `error=access_denied` with your `state` value. Work it like this:

1. Check your own app first. Two causes are yours to fix: a **Who can link** setting that reads "only" after your organization's name, and an app that isn't live when the person isn't on its **Test users** list.
2. Otherwise, tell the person that linking didn't complete. Don't assume that they declined.
3. Ask which Claude account they signed in with, and what role they hold in the organization they want to link.
4. To let them retry, send them to approve with a new pushed authorization request.